A developer who wants Claude to gain an additional ability and apply it on its own, whenever a task calls for it, should build that ability as a tool on an MCP (Model Context Protocol) server. Autonomous use is the deciding requirement here. Of the three server primitives (tools, resources and prompts), tools are the one whose use is left to the model.